Wholesale customers of a bakery approve the login with their Claude accounts, and then the ordering site's authentication library throws the token out. The developer suspects bad credentials, but an algorithm mismatch is worth checking. With Sign in with Claude (beta), Anthropic signs each ID token, and the token's header records the signing algorithm in a value named `alg`. Anthropic uses ES256 until the app is switched to RS256 in the Claude Console, so a library that expects RS256 can reject those default tokens. To diagnose it, the developer reads `alg` from the rejected token's header and compares it with the algorithm that the library expects. If the header says ES256, the library expects RS256, and the library is able to verify ES256, the fix is to set the library to ES256.